**My Google Cloud KMS key is created and shared with Anthropic. What do I enter in the Claude Console to add it?**

For Claude Platform, go to **Encryption keys** on the Console's Data retention page and add your customer-managed encryption key (CMEK) like this:

1. Click **Add key** and type a **Display name**.
2. If the dialog box asks which provider you use, pick **Google Cloud KMS** and click **Continue**.
3. Compare the **Organization label** that the dialog box shows with the labels on your key, and make sure the key has it.
4. Paste the full resource name into **Key resource name**, then click **Add**.

That last field takes the whole path, not just the key's short name:

```text
projects/<your-project-id>/locations/<region>/keyRings/<your-keyring-name>/cryptoKeys/<your-key-name>
```